**Briefing: three companies running Claude-powered agents in production**

Anthropic's guide "Building Effective AI Agents" presents three companies as examples of organizations seeing results from autonomous agents in production. An agent, in this sense, is a system built on a large language model that directs its own process and tool use. All figures below are as reported in the guide.

*Coinbase.* The cryptocurrency exchange, which the guide described as managing $226 billion in quarterly trading volume, built agentic customer support systems powered by Claude. These agents handled thousands of messages per hour while maintaining 99.99% availability. The guide called that availability critical, since customers need constant access to their funds. It also reported that the platform had spawned 35-50 internal AI applications, changing how Coinbase serves millions of users globally.

*Tines.* This workflow orchestration and automation platform serves security and IT teams. It built agentic workflow systems with Claude whose agents handle workflow logic dynamically during execution. Complex multi-step security operations collapsed into single-agent operations, which corresponded to a 100x improvement in time-to-value.

*Gradient Labs.* The company builds customer operations agents for financial services. It deployed a customer support agent with Claude that understands customer queries within context and executes standard operating procedures. Resolution rates reached 80-90%, and the agents could handle complex workloads with limited human intervention, leaving employees able to focus on relationship building and other strategic work.